# Reading a session ID prefix: `clls_` and `cse_` in the Claude Compliance API

Session identifiers in the Claude Compliance API come in two forms, and the form of an ID determines whether a failed lookup returns 400 or 404.

**`clls_` identifies a local session**, one that runs on a user's machine. It is passed to `GET /v1/compliance/apps/sessions/local/{session_id}` or to `GET /v1/compliance/apps/sessions/local/{session_id}/messages`. A value that is not a well-formed `clls_` identifier is rejected with 400 Bad Request. An ID that matches no readable session gets a 404 from either endpoint with `Local session not found.`, and that one message covers four situations without saying which applies:

1. The session is not in an organization the key can read, which includes IDs from another parent organization.
2. No such session ever existed.
3. Zero data retention is in effect for the session.
4. All of the session's activity is older than the retention period of the organization that ran it.

**`cse_` identifies a remote session**, one that runs in the cloud. Its transcript is read with `GET /v1/compliance/apps/sessions/remote/{session_id}/messages`, where a malformed `cse_` value also yields 400 Bad Request. The 404 for this endpoint is `Remote session not found.` with type `not_found_error`. It appears when the ID does not exist, the session was deleted, the owning organization is unreadable to the key, or the session's `status` is still `pending`. A session that `GET /v1/compliance/apps/sessions/remote` no longer lists has been deleted, and its transcript is unrecoverable.

For a malformed ID of either kind, resending the same request does not help. The ID must be corrected first.